**Watching connection status, proxies and certificates in the Zoom Video SDK**

Network conditions reach a Windows Zoom Video SDK app at several levels of detail: overall status through `onUserOverallNetworkStatusChanged`, status for one `ZoomVideoSDKDataType` through `onUserNetworkStatusChanged`, and video status through `onUserVideoNetworkStatusChanged`. Finished proxy detection calls `onProxyDetectComplete`, a proxy settings notification calls `onProxySettingNotification`, and failed SSL certificate verification calls `onSSLCertVerifiedFailNotification`. Share network status has a callback on `IZoomVideoSDKDelegate` too, which the Zoom plugin's template labels deprecated:

```cpp
void onShareNetworkStatusChanged(ZoomVideoSDKNetworkStatus shareNetworkStatus,
                                 bool isSendingShare) override {
    // Called when share network status changes (deprecated)
}
```